**Are Asana's AI agents one general-purpose bot, or are they specialized?**

They are specialized. Anthropic's September 29, 2026 article on Asana says the agents are built around roles or types of work, for example content writer, insights analyst, project manager, work intake specialist, campaign analyst, or campaign coordinator. Each one arrives with pre-built skills based on Asana's research into how its customers do that kind of work, plus the integrations it would need, such as HubSpot or a document drive. People remain the ones who design the teams they work on, and each Asana employee gets a list of recommended agents to use in support of their team's goals.